# Zoom Docs Through MCP: Server, Tools, Scope and Results

Anthropic's knowledge-work-plugins repository on GitHub includes a partner-built Zoom plugin, a Claude plugin for planning, building and debugging Zoom integrations. One of its skills, zoom-mcp, covers working with Zoom through MCP (Model Context Protocol) servers, which expose tools that an MCP client can call. The skill's example titled "Create a Zoom Doc" sets out how documents are handled.

Document work has its own server. The skill directs both the creation and the retrieval of Zoom Docs to the dedicated `zoom-docs-mcp` server. It names two tools as the official documented docs tools: `create_file_with_content` and `get_file_content`.

Creating a document depends on a scope, which is a named permission. The example lists a single required scope, `docs:write:import`.

The skill also records what a successful `create_file_with_content` call gives back, under the heading "Verified Result Shape." Two fields are returned, `file_id` and `file_link`. That statement comes with a qualification about clients. According to the skill, a client can be expected to expose at least the ID of the created file, and in practice it often exposes a direct Docs link as well. The ID is therefore the minimum to count on, while the link is common but is not promised for every client. The skill's instruction on this point reads: "Always parse the actual response you receive from the MCP client."